Two environments at a podcast network use nearly identical settings for storing transcripts in Amazon S3. Staging names only a bucket and works. Production copies that file, but its host has no `AWS_REGION` variable, so a required value is missing.

For the `s3` file store of a self-hosted Claude Managed Agents server, which backs the Files API when `files.store.backend` is `s3`, two settings apply. `files.store.s3.bucket` (`CMA_FILES__STORE__S3__BUCKET`) holds the bucket name and has no default. `files.store.s3.region` (`CMA_FILES__STORE__S3__REGION`) holds the bucket's AWS Region. It falls back to the value of `AWS_REGION`, and it is required whenever that variable isn't set.

Staging was relying on the fallback. In production, the network adds `files.store.s3.region` to the YAML settings file and restarts the server. The `s3` backend also needs `store.backend: postgres`.